The sync sub-mode of `/ip-legal:portfolio --update`, from the ip-legal plugin in Anthropic's claude-for-legal repository, applies when an IP management system such as Anaqua or CPA Global is connected. The skill instructs Claude to pull the latest docket, reconcile it with the portfolio register (the skill's own list of assets and deadlines), and flag mismatches. Where the two disagree, the system of record wins, so the register is updated to match it. Anything that the register held and the system lacks is surfaced to the user.